A freelance translator in Lisbon had been using Claude for a while and heard from a friend that Anthropic had changed its user agreement in spring 2024. She wanted to know which agreement it was and the date the new wording started to apply, without guessing from forum posts.

The place to look is the Claude Help Center article titled "Terms of Service Updates." It summarized changes to one specific agreement, Anthropic's Consumer Terms of Service, and it gave the date on which those changes took effect: April 15, 2024. With that article, the translator can answer both of her questions. The agreement was the Consumer Terms of Service, and the revised text applied from April 15, 2024. The article was a summary of key changes, and Anthropic encouraged users to read the updated terms in full.